**Q: Three orgs under one parent. Three separate switches for the Compliance API?**

One switch. The Compliance API, which reads records for audits, belongs to a set of Claude features that are turned on once for the parent organization and then apply to every organization linked to it. The parent organization normally comes with Claude Enterprise and can hold both Claude Console organizations and Claude Enterprise organizations.

So if your parent holds, say, one Claude Enterprise organization and two Claude Console organizations, turning the Compliance API on for the parent covers all three. You don't repeat the step inside each linked organization.